Olu is a consultant whose client cannot state in a sentence what makes their product different, and the rivals' websites never state their own positions outright either. The competitive-brief skill in the marketing plugin of Anthropic's knowledge-work-plugins repository handles both with a positioning statement, which it defines, or reverse-engineers, for the user's company and each competitor. The template is:

> For [target audience], [product/company] is the [category] that [key benefit/differentiator] because [reason to believe].

The skill gives this example:

> For mid-market SaaS marketing teams, Acme is the campaign management platform that unifies planning and execution in one workspace because it is built on a single data model that eliminates tool fragmentation.

Since every company's statement fills the same five slots, Olu can line them up and see where audiences, categories or benefits overlap. The command is `/competitive-brief`.